An insurance claims tool sends photos of dented cars to an agent as web links. After the team moved to a self-hosted Claude Managed Agents server that reaches the model through a model gateway, the agent seemed unable to see the pictures.

The cause is the route that model calls take. An image or document with a `url` source in a user message loads if the self-hosted server calls the Claude API with no model gateway. In other setups, the model receives only the URL and never gets the content behind it.

The fix is to put the content in the message itself. Photos go in with a `base64` source. A document, such as a repair estimate, can use either a `base64` source or a `text` source.